**Protocol translation in Claude SDK platform clients**

Protocol translation, in the cloud platform clients of the Claude SDKs, means moving `model` into the URL and moving `anthropic_version` and `anthropic_beta` into the body. The SDKs' shared rules, in the anthropic-sdk-rust CLAUDE.md, count this as mapping, not rewriting the request. The platform clients each resolve credentials and translate requests, so they are copies of one another.